A QA analyst must show that a Claude Tag gateway turns away bad tokens, but her build machine has no internet access and she has no real tokens.

The test suite in `tests/` of anthropics/claude-tag-wif-gateway-sample needs neither. It runs fully offline with no Anthropic dependency:

```bash
.venv/bin/python -m pytest
```

The tests mint tokens with locally generated throwaway keys. They verify that the gateway rejects tokens with the wrong audience, a bad signature, an expired lifetime, the wrong issuer, `alg=none`, an unknown key id or missing claims, and that it accepts a valid token against a local JWKS (key set).

`tests/test_issuers.py` covers the accepted issuer list: the default, one explicit issuer, two issuers verified with their own keys, a token naming an unlisted issuer, and a token signed with another issuer's key.